The file `~/.claude/plugins/config/claude-for-legal/litigation-legal/CLAUDE.md` holds the configuration for Anthropic's Litigation Counsel Plugin, `litigation-legal`, and updating the plugin does not remove it. Its content is the house practice profile, a single profile that carries over to every matter the counsel handles. Users create it on their first run of the plugin by invoking the command `/litigation-legal:cold-start-interview`.